`session.transcript.claudeServerToolActivities` lists every server-side tool round-trip in a conversation. It belongs to Claude for Foundation Models, the beta Swift package for Apple's Foundation Models framework on the OS 27 betas, where server-side tools are web search, web fetch and code execution. The list also pairs a call with a result that only arrived in a later response, which happens when the model called one of your own tools alongside the search.

```swift
let activities = session.transcript.claudeServerToolActivities
```